# Design note: choosing a minimum Claude Code version for our mod

Our mod, a Claude Code plugin that hooks events, stores values in `$.state`, tracks subagents, and changes the tool list during a conversation. Each feature has a version threshold.

**State and the types file.** Using `$.state` obliges us to ship a file declaring our `PluginState` values, and adding a namespace to the mods API would do the same. The file lives at `types/index.d.ts` unless the manifest's `types` field points elsewhere. Leaving `types` out of the manifest needs v2.1.299 or later, so supporting older installs means setting it.

**Resumed subagents.** Since v2.1.299, the `agent.spawn` hook runs not only for starting agents but also when a subagent that finished or stopped is about to run again, as when Claude uses the `SendMessage` tool on it. Such an event has `e.resume` set to `{ agentId }`, and our counter skips it to avoid counting one subagent twice. Earlier versions didn't run the hook on a resume at all. Refusing resumes there would need a second code path: a `tool.call` hook matching `SendMessage`.

**Tool list changes.** Updating the main conversation's tools takes `$.ui.invalidate('tool.offer')` plus a `tool.offer` hook that returns `{ isOffered, breakPromptCache: true }`. The prompt cache starts over afterward. This needs v2.1.331 or later.

**Decision.** We require v2.1.331, the highest of these thresholds. That removes the `tool.call` fallback and lets us omit `types`.

**Reference copy.** Events, methods, and props are declared, each with an explanatory comment above it, in `mods/types/claude-code.d.ts` in the `anthropics/claude-code` GitHub repository. That file can be ahead of or behind an installed build, so we check names against the copy Claude Code writes into the mod's directory.